Marcus runs a regional sales team and asked legal whether he could move ahead with a new vendor contract. The answer came back as four pages of clause analysis. He skimmed the first paragraph and messaged the lawyer, Ines, to ask what it meant, so she ended up explaining her review twice.

Ines can avoid the second round with `/stakeholder-summary`, a skill in the Commercial Legal plugin for Claude Cowork. It translates a contract review into a summary that the business stakeholder will actually read. The review itself can come from the plugin's `/review` skill, which checks a vendor agreement, NDA or SaaS subscription against the team's playbook. Once the review is done, Ines runs `/stakeholder-summary` and sends Marcus the result, while the detailed analysis stays with legal.